A backend developer configured a token file to be masked rather than denied, expecting her sandboxed tool to be able to open it. On her Windows machine the tool cannot read the file at all.

This is how Anthropic Sandbox Runtime (srt) behaves on Windows, where support is alpha. An entry in `credentials.files` receives the same DENY access control entry (ACE) that `filesystem.denyRead` produces, and it does so for `mode: "deny"` and `mode: "mask"` alike. The reason lies in the mechanism: Windows filesystem isolation in srt is enforced by NTFS access control lists (ACLs), and an ACL cannot redirect a read. A masked file is therefore unreadable inside the sandbox, as it is on macOS. Switching her entry between the two modes will not make the file readable on Windows.